Wanting batched Claude requests to be processed faster, and not only more cheaply, leads to the same feature that is often chosen for savings. When requests in a Message Batch repeat a long piece of content, caching it may cut both the time and the price. Neither gain is assured, as asynchronous and concurrent processing makes cache hits best-effort. The feature is prompt caching, which the Message Batches API supports.